Jonas, a front-end developer, runs the MCP Inspector on a remote test machine and forwards only its web port. The Inspector's page works, but the interface that he built as an MCP App never shows up in the **Apps** tab.

MCP Apps depend on a sandbox that the MCP Inspector serves from a separate listener. Its port is `6275` by default and is set with `MCP_SANDBOX_PORT`. When the Inspector is hosted off loopback, that port has to be exposed or forwarded alongside the web port, so Jonas forwards it as well.

The address in his browser also matters. MCP Apps can't render at a bare IPv6 literal, because a bracketed IPv6 literal isn't a valid host-source in a Content Security Policy (CSP). If Jonas has been typing the machine's IPv6 address, he switches to a hostname or an IPv4 address.